Daniel manages a team of account executives and notices that each of them loses most of an afternoon researching a company before a pitch. He is looking at tools for Claude and wants to know what any of them promise about that lost time.

One candidate is Sumble, a plugin in the Claude marketplace for researching companies. Its listing claims that Sumble turns hours of manual account research into a single query. That is the listing's own claim about the product. The work it refers to is what the listing describes elsewhere: finding what technologies a company uses, who works there, what roles it is hiring for, and how its teams are structured. Daniel can treat "hours into a single query" as Sumble's stated pitch and test it against his team's own research routine after adding the plugin to Claude.